Enterprise Frontier Safeguards (EFS), Anthropic's beta Zero Data Retention (ZDR) offering for Claude's most capable models, should be used in a new organization when a company has both a Business Associate Agreement (BAA) with Anthropic and Legacy ZDR. Such a company should not confirm that its current organization is free of protected health information (PHI). This applies in the Verification Portal and equally in dealings with its account team.